Tomasz, a DevOps engineer, already has an Admin API key for his Anthropic organization. He reuses it in a new script that should show the service accounts in a workspace, and the call does not work even though the URL is correct.

The credential is the problem. List Service Account Workspace Members, a beta organization endpoint of the Claude API at `GET /v1/organizations/workspaces/{workspace_id}/service_accounts`, does not accept Admin API keys. It requires an OAuth access token carrying the `org:admin` scope, where a scope is the permission label attached to the token.

Tomasz gets such a token from `ant auth login --scope org:admin` or from a workload identity federation (WIF) rule. He then sends it as the bearer token in the `Authorization: Bearer` header in place of the Admin API key.